**`GATEWAY_TENANTS` is not an identity provider**

`GATEWAY_TENANTS` is the static map of bearer tokens to tenants used by the gateway in the Kubernetes hosting tier for the Claude Agent SDK in Anthropic's claude-cookbooks repository. It is a stand-in for real credentials. The tokens have no issuance, rotation or revocation, and there is no per-tenant role-based access control (RBAC). The tier's README says to swap the gateway's `authenticate()` function for your own identity provider (IdP). After that swap, the gateway's session ownership checks don't change.